To get significantly faster output token generation from Claude Opus 4.7, and pay a premium price for it, send the beta header `fast-mode-2026-02-01` and include these two request fields:

```json
{
  "model": "claude-opus-4-7",
  "speed": "fast"
}
```

The snippet shows only the relevant fields, not a full request. This combination turns on fast mode, a research preview feature that began supporting Claude Opus 4.7 on May 12, 2026.